A logistics firm's review tool shows only "400" when someone opens a flagged dispatch conversation, and the developer can't tell what broke. The workspace uses its own encryption key and its own storage bucket.

For a Safety Cases API message read (a request to read a flagged message), a 400 response carries the cause in `error.details.error_code`:

* `cmek_key_disabled`: your customer-managed key refused the read.
* `storage_bucket_unreadable`: your bucket refused the read.
* `customer_storage_refusal_unattributed`: either the key or the bucket refused it, and Anthropic can't tell which, so check both.

The developer should surface that field in the tool, so the key or the bucket gets examined as the code indicates. After fixing the cause, send the read again. If the 400 error continues, contact your Anthropic account team.